A data team's script asks an agent to rebuild a search index in the background. The reading loop quits the first time the session goes quiet, so nobody sees the agent's final report.

The loop treats every idle event as the end. In Claude Managed Agents (beta), a `session.status_idle` event has a stop reason, and `requires_action` means a tool call waits on the client, so the turn isn't over. A client for async tools, which run slow custom tools in the background, keeps reading at that point. It stops on idle with any other stop reason, or on `session.status_terminated`. In the Python SDK, with `stream` from `client.beta.sessions.events.stream(session_id)`:

```python
for event in stream:
    match event.type:
        case "session.status_idle":
            if event.stop_reason.type != "requires_action":
                print(f"Session idle: {event.stop_reason.type}")
                break
        case "session.status_terminated":
            break
```

A completed turn prints `Session idle: end_turn`.